`SetParams()` has the same side effect as `PushMessages()` in the C# SDK's tool runner, a beta helper that loops over Claude API requests and runs tools. Either method flags the runner's state as modified. For that turn, the runner then skips its auto-append of the assistant message and tool results, and it does not execute the turn's tool calls. The calling code has to push the assistant message and a tool result itself, or the conversation makes no forward progress.